**Q: Does every employee have to click Add or Connect for each MCP server we push out in Claude Desktop, or can it just connect?**

It can connect without a click in Claude Desktop 20.10192.0 or later, for a managed server set to **Bring your own client**. Turn on one of two switches in the server's OAuth fields and fill in the fields it requires, including **Scope**. **Auto-connect** (`oauth.autoConnect`) signs users in with their Windows account, while macOS and Linux users still click. **Auto-connect with your identity provider** (`oauth.enterpriseManaged`) uses the identity provider at which the user signs in to Claude Desktop, and requires **Authorization server**. Both switches are off by default, and earlier versions ignore both keys.